`{"type": "auto", "disable_parallel_tool_use": true}` is the `tool_choice` value that limits tool calls on Claude models without forced tool use. Those models return a 400 error for the types `any` and `tool`, so the exactly-one-call configuration is unavailable to them in the Claude API. The `auto` form gives a looser guarantee: Claude makes at most one tool call per response and may make none.

```json
{
  "tool_choice": {"type": "auto", "disable_parallel_tool_use": true}
}
```